**I've always estimated about 3.5 characters per token for Claude. Does that rule of thumb still hold everywhere?**

It holds only for earlier Claude models, and only for English. On those models, a token (the smallest unit of text the model handles) represents approximately 3.5 English characters. Claude 4.7 and later models, along with Claude Mythos Preview, use a newer tokenizer that generates approximately 30 percent more tokens from the same text, so the 3.5 estimate would undercount there. The ratio also depends on language, which means it shouldn't be carried over to non-English text. When an estimate isn't good enough, token counting with the model you plan to use gives exact counts.